**Our cloud team runs a cleanup job that removes old KMS keys. If it ever wipes the key attached to our Claude Platform workspace, can Anthropic support get the data back, or switch the workspace off that key first?**

Neither is possible. Once a customer-managed encryption key (CMEK) is attached to a Claude Platform workspace, the attachment stays, and you can't undo it. Should that key be deleted afterward, the data it protects is beyond Anthropic's ability to recover.

So exclude the key from the cleanup job before you attach it, whether it lives in AWS KMS, Google Cloud KMS, or Azure Key Vault. Also check the workspace ID and the external key ID twice before sending the Admin API request that sets `external_key_id` on the workspace, since that request is the irreversible one.